JSON is converted twice when a Go program executes a Claude API tool call. After a switch on the name of the `anthropic.ToolUseBlock` picks the function to run, the raw input from `variant.JSON.Input.Raw()` is unmarshaled into a struct. The function's response is then marshaled into bytes. Below, `variant` is the tool use block and `GetCoordinates` is application code. The Anthropic Go SDK wraps the bytes, as a string with the block's ID, using `anthropic.NewToolResultBlock`.

```go
var input struct {
	Location string `json:"location"`
}
if err := json.Unmarshal([]byte(variant.JSON.Input.Raw()), &input); err != nil {
	panic(err)
}

b, err := json.Marshal(GetCoordinates(input.Location))
if err != nil {
	panic(err)
}
result := anthropic.NewToolResultBlock(block.ID, string(b), false)
```